**The "Send to Claude" checkbox on comments in Claude Slides and Claude Design**

"Send to Claude" is a checkbox that appears before the send button when you write a comment on a deck or a design. It sets whether the comment also goes to Claude as a request. Adding comments isn't possible for people who have view-only access to the artifact. Claude Slides and Claude Design are available on Free, Pro, Max, Ultra, Team, and Enterprise plans; Enterprise owners can enable them in Organization settings > Artifacts before the default date of October 15, 2026.